**The `claude agents` command**

`claude agents` is a Claude Code CLI command that was added in version 2.1.50, released February 20, 2026. As introduced in that release, its job was to list all configured agents. It is a subcommand of `claude` and is entered on the command line as shown here.

```bash
claude agents
```